**Pre-launch audit: a message thread service on Claude Platform on AWS**

Message threads are in beta on Claude Platform on AWS, as on the Claude API, and use the header `message-threads-2026-08-12`. A thread stores the conversation so that a continue request sends only new messages. When the API can't continue, it returns a 404 with the code `thread_not_found` and gives no reason, so this audit removes causes in advance.

1. **Does one IAM identity sign the whole thread?** Every request must be signed with credentials for the IAM role or IAM user that created it.
2. **Is the sender stable in general?** Keep one organization, one workspace, and one API key, user or service account for all requests of a thread. A thread created with a workspace key (legacy) stays tied to that key.
3. **Is the `passthrough` user profile ID consistent?** Send the same ID on all requests or on none. Adding, changing or omitting it relative to the create request produces `thread_not_found`. If a bug caused the mismatch, fix the ID and retry, since replaying the conversation can lose earlier thinking blocks.
4. **Does the handler read the error code?** A request for a nonexistent model also returns 404. Check that `error.details.error_code` equals `thread_not_found` before sending a replay.
5. **Do you log enough about the previous response?** With identity ruled out, look there: it may contain a `compaction` block, may still be generating, may have come from a fallback model where fallbacks are in use, or may have been served but not stored, like one ending in a tool call cut off by `max_tokens`. Expiry is also possible.